The Claude in Academy toggle, which normally lets Owners and Primary Owners on Team and Enterprise plans decide whether users can use Claude in Claude Academy, is locked in an organization with a HIPAA-ready configuration. It shows the message "Your organization's policy doesn't allow changing this setting." Users in that organization can still sign in to Claude Academy and view courses.